A junior attorney inherits a stalled post-acquisition task involving an office lease. He needs to record that legal is only assisting, that the task is stuck, and that it waits on another item.

The workplan item structure in the integration-management skill's tracker has fields for all of this. The skill is part of the corporate-legal plugin in Anthropic's anthropics/claude-for-legal repository, and "pa" below means purchase agreement:

```yaml
  owner: "[legal-owns / legal-supports]"
  workstream: "[legal / hr / it / finance / real-estate / other]"
  priority: "[critical / high / medium / low]"
  deadline_basis: "[pa-obligation / regulatory / best-practice]"
  status: "[not_started / in_progress / complete / blocked / deferred]"
  blocker: "[description or null]"
  depends_on: "[item id or null]"
```

His item would be `legal-supports`, `real-estate` and `blocked`, with the obstacle described in `blocker` and the other item's id in `depends_on`. The `deadline_basis` field shows where the due date comes from.